Claude Tag API audits have five gaps. Targets, the attachments of a Bundle (a named set of access such as connectors and repositories), show only Slack channels and workspaces. Some Bundles aren't listed, namely those that Claude Tag manages. Some channels aren't listed, because lists hold only channels that are set up. Some Enterprise Grid workspaces aren't listed when they aren't set up. Finally, channels shared across Grid workspaces can differ from what the API returns. The API is in beta and available to Claude Enterprise organizations only.